Marta runs the technical side of virtual museum tours. The guide's app should be able to ask the Linux bot in the session "are you still there?" and get an answer that goes to the guide alone.

A ping/pong pattern for this appears in the Linux example for the Zoom Video SDK command channel, part of the Zoom plugin in anthropics/knowledge-work-plugins. The command channel passes custom strings between participants in a session, and here the strings are formatted as JSON. The delegate's `HandleCommand` method receives the sender and the command:

```cpp
void HandleCommand(IZoomVideoSDKUser* sender, const std::string& cmd) {
    if (cmd.find("\"type\":\"ping\"") != std::string::npos) {
        m_cmdHandler->SendToUser(sender, "{\"type\":\"pong\"}");
    }
}
```

The check is a substring search for `"type":"ping"`. On a match, `SendToUser`, a method of the example's `CommandHandler` helper, sends `{"type":"pong"}` to the sender only, so the visitors' apps receive nothing.